# Which Workflow Handles the Task? A Guide to Anthropic's Legal Team Setup

Anthropic's legal team has made four Claude-powered workflows part of daily practice, as described in the company's guide "How Anthropic's Legal team uses Claude." Two conditions are common to all of them: the work follows a standard shape, and a lawyer reviews it before anything moves downstream.

**If an employee wants to consult or join a nonprofit board,** the Outside Business Activity Request Form applies. It speeds up conflict-of-interest review and removes routine cases from employment lawyers, who had been spending significant time on such forms.

**If a new privacy impact assessment (PIA) is needed,** a lawyer can ask Claude to read the prior assessments, apply the standard concerns from the team's Skill, and produce a draft. Reviewing and finalizing remain the lawyer's job. Anthropic puts the end-to-end time at thirty minutes per PIA, down from roughly two hours.

**If two versions of a contract need comparing,** the redlining workflow applies. Working with documents in Google Docs and Microsoft 365, Claude highlights the changes between versions and recommends language from the company's commercial playbook, a task that is time-consuming by hand.

**If a reviewer is unsure about a piece of contract language,** the question can be asked directly in the document. Claude is configured to comment inside Google Docs with suggested edits in real time, so the reviewer learns immediately whether the language meets the company's standard.

**If a marketing draft is headed to Legal,** it falls under the remaining workflow, marketing review.